The plan sign-off for a Claude cost-reduction search should contain the three adoption gates whenever the goal is lower cost subject to quality, because those gates are the objective. The quality band gate keeps the held-out score within a named band of the incumbent. The cost margin gate demands a result strictly cheaper beyond a registered margin, at the stated pricing basis. The mechanism gate requires the predicted mechanism to appear in the measurements. A candidate change is adopted only when all three pass.